**Incident review: a token request carried a placeholder instead of a secret**

*System.* An agent on Claude Managed Agents (beta) calls a partner API through an OAuth client-credentials grant. The client secret was stored in a vault as an `environment_variable` credential. The sandbox holds an opaque placeholder for such a credential, and the real value is substituted as the request leaves.

*Symptom.* The partner's token endpoint returned its own authentication error, and its logs showed the placeholder string in the form-encoded body.

*Cause.* A literal placeholder at the destination has two possible explanations: the host is not covered by the credential's `networking.allowed_hosts`, or the part of the request holding the placeholder is disabled in `injection_location`. A placeholder in a disabled location is neither replaced nor removed. The host was listed, so the location was at fault. An engineer had created the credential in the Claude Console, which enables header injection only unless body injection is turned on in the form.

*First fix.* The credential was updated with:

```json
{"injection_location": {"body": true}}
```

Updates merge field by field, so `header` stayed enabled and `body` joined it.

*Second finding.* The grant then succeeded, and the partner's session token reached the sandbox unredacted, because substitution applies to outbound traffic only.

*Final arrangement.* Our backend now performs the exchange and stores the resulting token in the vault, which is the recommended pattern for exchange-based flows. The client sends that token in a header, so the credential holding it is header-only. An existing credential with both locations enabled can be narrowed the same way by updating `injection_location` with `{"body": false}`, which leaves `header` as it was.